**Reference card: thinking retention by Claude model family**

When an application returns thinking blocks (Claude's recorded reasoning) to the Claude API, the model decides which ones remain in context. Developers have nothing to remove by hand. Each model follows one of two defaults.

| Family | Keeps thinking from all earlier turns | Keeps only the turn in progress |
| --- | --- | --- |
| Claude Fable | 5.2, 5.1, 5 | none |
| Claude Mythos | 5.2, 5.1, 5, Preview | none |
| Claude Opus | 5.6, 5.5, 5, 4.8, 4.7, 4.6, 4.5 | 4.1\*, 4\* |
| Claude Sonnet | 5.6, 5.5, 5, 4.6 | 4.5\*, 4\* |
| Claude Haiku | 5.5 | 4.5 |

\* On platforms that still serve these models.

**Reading the table.** The version number 4.5 does not predict the behavior. Claude Opus 4.5 retains earlier thinking, while Claude Sonnet 4.5 and Claude Haiku 4.5 hold only the current turn's. In the Haiku family, the two versions sit on opposite sides: Claude Haiku 5.5 keeps everything and Claude Haiku 4.5 does not.

**Overriding a default.** Thinking block clearing moves a model away from its default in either direction. It also covers progress updates.

**Status.** Thinking context and caching is a stable feature. It is eligible for zero data retention (ZDR), and restrictions apply to Covered Models.

**Platforms where it is stable.**

- Claude API
- Amazon Bedrock
- Amazon Bedrock (bedrock-runtime)
- Claude Platform on AWS
- Claude Models on Google Cloud (Anthropic managed)
- Claude Models on Google Cloud (Google managed)
- Microsoft Foundry